Three or more corroborating sources, together with explicit guidance, earn a brand guideline section a rating of high confidence. With 1-2 sources, or when inferred from patterns, it is rated medium, and a single source, inference or conflicting data marks it as low. This scale follows the methodology in `references/confidence-scoring.md` and is applied to every guideline section by guideline-generation, a skill in the Brand Voice plugin that Tribe AI built for Claude Cowork.